# How to Override a Single Built-in Tool in Managed Agents

These steps apply to the Claude API's Create Agent call (`POST /v1/agents`), a beta endpoint that needs the `anthropic-beta` header value `managed-agents-2026-04-01`. The goal is an agent whose `write` tool is off and whose `bash` calls wait for a person's approval.

1. **Add the built-in toolset.** Put an entry with `type: "agent_toolset_20260401"` in the `tools` array. This entry configures the built-in agent tools and turns groups of them on or off.
2. **Open a `configs` array.** It is optional, and each item is an override for one tool.
3. **Name the tool.** Overrides exist for tools including `bash`, `edit`, `read`, `write`, `glob`, `grep` and `web_fetch`. The `name` field is required and must be exactly the tool's name. A `type` field with the same string is allowed but can be left out.
4. **Set `enabled` if availability should change.** This boolean (or null) decides whether the tool is enabled and available to Claude, and it takes precedence over the `default_config` setting.
5. **Set `permission_policy` if approval should change.** Use `always_allow` to approve calls with no user confirmation, `always_ask` to require confirmation before a call executes, or `auto` to let the server decide call by call.

The resulting `tools` fragment:

```json
{
  "tools": [
    {
      "type": "agent_toolset_20260401",
      "configs": [
        { "name": "write", "enabled": false },
        {
          "type": "bash",
          "name": "bash",
          "permission_policy": { "type": "always_ask" }
        }
      ]
    }
  ]
}
```

The first override omits `type` and the second includes it; both forms are valid. A policy is written as an object with its own `type`, as in `{"type": "always_ask"}`.